**Q: Reviewing a teammate's PR that uses `inline-tools-2026-09-15`. Which block types should I expect inside the appended system message?**

Expect two. Under this Claude API beta, an appended `role: "system"` message changes tools with `tool_addition` or `tool_removal`. A `tool_addition` that defines a tool by value has a `tool` of type `tool_definition`, and its `definition` holds the complete entry you would otherwise place in `tools`: name, description and `input_schema`.

```json
{
  "role": "system",
  "content": [{
    "type": "tool_addition",
    "tool": {
      "type": "tool_definition",
      "definition": {
        "name": "lookup_flight",
        "description": "Look up a flight by its number.",
        "input_schema": {
          "type": "object",
          "properties": {"flight_number": {"type": "string"}}
        }
      }
    }
  }]
}
```

A `tool_removal` withdraws a tool and identifies it by reference, so it does not repeat the definition.